A single Admin API call has to do double duty while Enterprise Frontier Safeguards (EFS) is being enabled in a workspace that is already linked to one customer's user profile. A script that attaches the customer's bucket in one request and changes the review setting in another departs from the procedure. The customer's key, if there is one, may wait for a later request as long as no traffic goes through the workspace until then. What travels together with the bucket attachment is turning off Anthropic Human Review.